**Sorting user profiles by name and passing a workspace in PHP**

To get the user profile list ordered by name, PHP code uses `order_by=name`, which became available on 2026-08-31 in release 0.45.0 of the Anthropic PHP SDK. Passing a workspace to the user profiles methods came later, on 2026-09-15 in 0.49.0, through `workspace_id`. Between those two, the 2026-09-10 release numbered 0.48.0 introduced `external_user_details` and a beta value spelled `user-profiles-2026-09-04`.